**Sett's headline says one week to 75 minutes, but I also saw that an ad takes a month. Which is it?**

Both figures appear in Anthropic's case study on Sett, and they describe different things. Before Sett put Claude into its agentic system, a single playable ad (an interactive mini-game advertisement) required about a month of human planning, design, creative coding and iteration. The last-mile work for one ad was about one week, where Sett's "Last Mile" refers to the human work left after AI completes its portion of a task. With Claude as the core model, specifically Opus 4.5, that week dropped to 75 minutes.